# Review notes on a Claude Code hooks proposal

A teammate proposed four hooks for a Claude Code project. These notes check each one against the hook changes released in May 2026.

**A command hook whose path placeholder is wrapped in escaped quotes.** The quoting can go. Claude Code 2.1.139 (May 11, 2026) added the exec form, a hook field typed `args: string[]`. It spawned the command directly without a shell, so path placeholders never needed quoting.

**A `PostToolUse` hook that rejects bad results.** The proposal wants Claude to learn why a result was rejected and keep working. Version 2.1.139 added a config option for `PostToolUse` hooks that did this:

```json
"continueOnBlock": true
```

With the value `true`, the hook's rejection reason was fed back to Claude and the turn continued.

**A hook that rings the terminal bell.** This hook has no controlling terminal to write to. Version 2.1.141 (May 13, 2026) added the `terminalSequence` field to hook JSON output, which let hooks emit desktop notifications, window titles, and bells without one. Note the difference in location: `args` and `continueOnBlock` belong to the hook's configuration, while `terminalSequence` belongs to what the hook outputs.

**A prompt-type hook on `SessionStart`.** Change its type. From version 2.1.142 (May 14, 2026), configuring a prompt-type or agent-type hook for `SessionStart`, `Setup`, or `SubagentStart` showed a clear "use a command-type hook instead" error.